An infrastructure lead at a ticketing company plans a short maintenance window for the OAuth server that issues tokens for the events API. She wants to know what Claude in Slack will do meanwhile, and whether she can ask it to back off for longer.

Her setup is a Claude Tag authorization server connection, in which Claude exchanges a short-lived identity token for an access token at her token endpoint. After a refusal, or any other failed exchange, the agent's request fails with an error, and Claude doesn't try the exchange again for a few seconds.

She can lengthen that pause. A `Retry-After` header from the token endpoint on a `429` or `503` response extends the wait. During maintenance, her endpoint can answer `503` with `Retry-After`, and under heavy load it can answer `429` with the same header.